# How to list an organization's GitHub-synchronized plugin marketplaces

These steps use curl with List Plugin Marketplaces in the Claude API, which returns the marketplaces that hold Plugins, newest first. The Plugins API works for Claude Enterprise organizations only, excluding those with HIPAA readiness enabled.

**1. Pick a credential.** Use an Admin API key that has the `read:plugins` or `read:org_audit` scope. A Compliance Access Key with `read:compliance_org_data` also works, but only while the Compliance API is enabled.

**2. Set a header.** You may send `anthropic-beta: ce-plugins-2026-09-01`, though it is optional. If you leave it out, `anthropic-version` becomes mandatory.

**3. Narrow the list.** The endpoint covers the organization's own marketplaces and members' personal ones. Pass `owner_type=organization` for the former or `owner_type=user` for the latter. The `source` parameter selects `manual` (uploaded Plugins) or one of the Git-synchronized kinds: `github`, `gitlab` or `public_git`. Anthropic's own catalog, `directory`, never appears in this list.

```bash
curl "https://api.anthropic.com/v1/organizations/plugin_marketplaces?owner_type=organization&source=github&limit=100" \
    -H 'anthropic-version: 2026-10-21' \
    -H "Authorization: Bearer $ANTHROPIC_API_KEY"
```

**4. Follow the pages.** The response holds a `data` array of `plugin_marketplace` objects and a `next_page` value, which is a string or null. A page contains 20 items unless `limit` says otherwise, and `limit` accepts 1 to 1000. When `next_page` is a string, send it back as `page`, a parameter of at most 2048 characters:

```bash
curl "https://api.anthropic.com/v1/organizations/plugin_marketplaces?owner_type=organization&source=github&limit=100&page=$NEXT_PAGE" \
    -H 'anthropic-version: 2026-10-21' \
    -H "Authorization: Bearer $ANTHROPIC_API_KEY"
```